**Letting people sign in with Google in a 3P deployment**

Google sign-in in a third-party (3P) deployment of Claude Desktop needs an OAuth client of the desktop-app kind, entered in `inferenceVertexOAuthClientId` and `inferenceVertexOAuthClientSecret`. It also needs models named in `inferenceModels` and the value `interactive` for `inferenceCredentialKind`. Wait to configure this until every computer runs v19.28495.1, the release of 2026-12-15 that introduced it. That release also put two new inference providers in the Admin Console: Claude Platform on AWS, and the one that Google sign-in serves, Claude Models on Google Cloud (Anthropic managed).